**Q: We'll issue from our corporate PKI for MCP Tunnels. What must the CA certificate look like? I was planning to upload our whole chain as one PEM bundle.**

Upload a single certificate instead of a bundle. For MCP Tunnels (private beta), a CA certificate from your own PKI is registered with `POST /v1/tunnels/{id}/certificates` and must meet all of these conditions:

- It is one PEM-encoded certificate of at most 8 KB.
- Its BasicConstraints extension has `CA:TRUE` and is marked critical.
- It has a SubjectKeyIdentifier extension.
- Its KeyUsage includes `keyCertSign`.
- It is within its validity period.
- Its key is RSA 2048-bit or larger, or ECDSA P-256 or larger.
- Its signature uses SHA-256 or stronger.

The gateway's server certificate must be signed directly by a CA registered on the tunnel.